**Can I delete my hand-written stream accumulator in C#?**

*I inherited a service on the Claude API C# SDK. It has a big class that appends text fragments, stitches tool arguments together and tracks token usage while a response streams. A teammate says all streaming clients need this. True?*

Not with this SDK. When you stream with the Claude API C# SDK, the SDK builds the final `Message` for you, including the content, the tool inputs, the stop reason and the usage. Assembling that object by hand from deltas, the incremental pieces that arrive during the stream, is work you should drop. With `parameters` as your `MessageCreateParams`, this call gives you the finished message:

```csharp
await client.Messages.CreateStreaming(parameters).Aggregate()
```

If you also react to events as they arrive, collect them with a `MessageContentAggregator` while reading.